**Organization-wide usage figures can be visible without matching IAM grants**

Narrow IAM policies do not hide organization-wide usage, cost, or rate limits from a person who is signed in to the Claude Console on Claude Platform on AWS. Certain Console pages skip IAM action checks, and this visibility holds for the Developer role as much as for Admin. An Admin session adds request metadata on the **Logs** page, plus changes to settings outside IAM such as organization and per-workspace spend limits. The IAM action that authorizes opening such a session is `AssumeConsole`.